Ravi runs several helper agents on a migration. One finished helper, woken by a message from another, suddenly asks permission. Later he switches models mid-session, yet a resumed helper keeps using the old one.

Both results match changes to subagents, the agents a session launches for part of its work, in Claude Code 2.1.327 (November 17, 2026).

First, a subagent resumed by a sibling subagent's message was changed to follow the session's permission settings. It may now ask, or be refused where nobody can answer, so Ravi's unattended runs can hit refusals.

Second, subagents launched without a model were changed to stay on the model they started on when resumed, including after `/model`. Running `/model` therefore doesn't move Ravi's resumed subagent to the newly chosen model.